Running this Anthropic Python SDK code on an Azure VM tests managed identity federation with the Claude API. `<APP_ID>` is the client ID of the audience app registration.

```python
import os

import anthropic
import requests
from anthropic import WorkloadIdentityCredentials


def fetch_entra_token() -> str:
    response = requests.get(
        "http://169.254.169.254/metadata/identity/oauth2/token",
        headers={"Metadata": "true"},
        params={"api-version": "2018-02-01", "resource": "api://<APP_ID>"},
        timeout=5,
    )
    response.raise_for_status()
    return response.json()["access_token"]


client = anthropic.Anthropic(
    credentials=WorkloadIdentityCredentials(
        identity_token_provider=fetch_entra_token,
        federation_rule_id=os.environ["ANTHROPIC_FEDERATION_RULE_ID"],
        organization_id=os.environ["ANTHROPIC_ORGANIZATION_ID"],
        service_account_id=os.environ["ANTHROPIC_SERVICE_ACCOUNT_ID"],
        workspace_id=os.environ.get("ANTHROPIC_WORKSPACE_ID"),
    ),
)

message = client.messages.create(
    model="claude-opus-5-6",
    max_tokens=1024,
    messages=[{"role": "user", "content": "Hello from Azure"}],
)
```

The SDK handles the Workload Identity Federation exchange. Success there is a `200` carrying `expires_in`, in seconds, and an `access_token` prefixed with `sk-ant-oat01-`.